A deployment run is the record that Claude Managed Agents (beta) generates each time a scheduled deployment attempts to trigger. The record exists whether the attempt succeeds or fails, so it lets you track outcomes independent of the session lifecycle. Failures have several possible causes. Two examples are an `environment` resource that has been archived and session creation that is rate-limited.